The documentation content at https://react-aria.adobe.com is what one plugin in the Claude marketplace relies on when it lets Claude browse documentation for building accessible UI components. According to its listing on claude.com, the plugin "Uses the React Aria documentation content available at https://react-aria.adobe.com." The plugin that does this is named React Aria.